**Q: I've worked with Zoom's API for a while, and I recall that recovering a whole meeting's recordings takes the meeting UUID, while recovering one recording takes the meeting ID plus a recording ID. Is my memory right?**

It is. The Zoom Meetings API recovers recordings with PUT requests, and the Zoom plugin's Meetings reference in anthropics/knowledge-work-plugins lists two of them under Cloud Recording:

```
PUT /meetings/{meetingId}/recordings/{recordingId}/status
PUT /meetings/{meetingUUID}/recordings/status
```

The first recovers a single recording, and its operation ID is `recordingStatusUpdateOne`. The second takes `meetingUUID` in the path and recovers meeting recordings, with operation ID `recordingStatusUpdate`. Every other Cloud Recording path that starts with `/meetings/` in that inventory uses `meetingId`.